A few large clears are cheaper on the prompt cache than a small one each turn. The reason is that Claude API context editing, which removes old tool uses or thinking, rewrites the cached conversation whenever it acts. A high trigger keeps it from acting often. To make sure that a clear which does happen removes enough to be worth the cache write, and is otherwise skipped, a developer sets the `clear_at_least` parameter to the minimum removal.